The tool runner, a beta helper in Anthropic's Claude API SDKs that executes tools on Claude's request, lets an application modify tool results before they are sent back, where the SDK supports it. One use is attaching metadata such as `cache_control`, which enables prompt caching on a tool result. Another is transforming the tool's output. Support varies by language: Python and TypeScript expose the results for editing, and C# currently does not.